Olga has just launched a small online bookshop and has read that Claude can answer marketing measurement questions through a connector. She has never signed up for the measurement service, and she asks a friend whether she can simply add it and start.

Not yet. The Lifesight connector for Claude requires an existing Lifesight account and access to a populated workspace, meaning one that already holds data. Olga has neither, so those come first.

Even with both in place, the insights available depend on the user's models, experiments and connected data sources. Two companies using the same Lifesight connector may therefore be able to ask different things. A team that wants Claude to discuss geo experiments, for example, depends on what experiments its workspace contains.